A second-year graduate student in cell biology has to propose a thesis project and keeps circling the same two tired ideas. She wants a structured way to come up with better ones before she commits years of her career.

Anthropic's Bio-Research plugin, in the knowledge-work-plugins GitHub repository, includes a skill called scientific-problem-selection. One of its reference files, `references/01-intuition-pumps.md`, is titled "Intuition Pumps for Scientific Problem Ideation." It helps scientists generate high-quality research ideas in two ways. It supplies systematic prompts, which it calls "intuition pumps," and it identifies common ideation traps. The prompts help her produce candidates, and the traps help her judge them critically. The file notes that this kind of structured ideation can significantly affect how scientists spend years of their career. She can use the plugin with Cowork or install it directly in Claude Code.